`VertexBackend` connects the Anthropic Java SDK to Claude Models on Google Cloud (Google managed), and `vertex.WithGoogleAuth()` fills that role in the Go SDK. Java needs two dependencies, shown here for Gradle:

```kotlin
implementation("com.anthropic:anthropic-java:3.27.0")
implementation("com.anthropic:anthropic-java-vertex:3.27.0")
```

Maven uses the same group, artifacts and version. Go also fetches two paths:

```bash
go get github.com/anthropics/anthropic-sdk-go/v2
go get github.com/anthropics/anthropic-sdk-go/v2/vertex
```